**Agent sessions and the half-price lane**

*We just adopted Claude Managed Agents, and finance wants to know whether the batch discount can cover that spend too. Is there a setting for it?*

No setting exists, because batch processing is not available for Managed Agents. Batch processing on Claude Platform means the Message Batches API, which accepts a group of Messages API requests, runs them asynchronously and charges 50 percent of standard prices. Its scope is the Messages API, and within that scope every model is supported.

For budgeting, split your workload in two. Calls that you make as Messages API requests and that can wait for results are candidates for a batch. Work that runs through Managed Agents cannot be submitted that way.